Can you have Claude point to supporting passages in your documents while working under zero data retention (ZDR)? Yes, with a caveat tied to the model: the models designated Covered Models are subject to restrictions. Apart from that exception, ZDR eligibility applies to the Claude API feature that extracts those passages and links them to Claude's claims, which is named citations.